**We ship our MCP server on both npm (1.3.0) and NuGet (1.0.0). I thought the server version had to equal the package version, so do we have to bump NuGet to match?**

No bump is needed. When `server.json` lists several underlying packages for the MCP Registry (in preview), the top-level `version` indicates the overall release version, and each package entry states its own version. Your case looks like this, with the server at `1.3.0`:

```json
{
  "version": "1.3.0",
  "packages": [
    {
      "registryType": "npm",
      "identifier": "@my-username/my-server",
      "version": "1.3.0",
      "transport": {
        "type": "stdio"
      }
    },
    {
      "registryType": "nuget",
      "identifier": "MyUsername.MyServer",
      "version": "1.0.0",
      "transport": {
        "type": "stdio"
      }
    }
  ]
}
```